A ferry operator's Go team is choosing how to run the sandbox for its crew-rostering agent on company servers, and the agent has to see a folder of rostering notes kept between sessions. In Claude Managed Agents, those notes belong in a memory store, a public beta collection of small text documents that persists across sessions.

The choice of worker decides whether the notes arrive. On a `self_hosted` environment, the SDK worker `EnvironmentWorker`, available in Python, TypeScript and Go, downloads each attached store to `/mnt/memory/<store-name>/` and reconciles that local copy with the store on an interval. The `ant` CLI worker does not mount memory stores, so the team should run the Go `EnvironmentWorker`.

Memory stores are not available on self-hosted environments on Claude Platform on AWS or Claude Models on Google Cloud (Anthropic managed).